**Q: What gross and EBITDA margins does the 3-statement-model skill in anthropics/financial-services treat as suspicious?**

Its formatting reference includes margin reasonability flags, each with a label of ERROR, WARNING or FLAG and a short note. Four of them cover these two margins.

- Gross Margin below 0% is an ERROR, with the note to review COGS (cost of goods sold).
- Gross Margin above 80% is a WARNING, with the note to verify revenue/COGS.
- EBITDA Margin below 0% is a FLAG for operating losses.
- EBITDA Margin above 50% is a WARNING that the figure is unusually high.

EBITDA is earnings before interest, taxes, depreciation and amortization. As an example, a Gross Margin of 85% draws a WARNING rather than an ERROR.